Claude may have read a teammate's comment in your Claude Code session and still not have replied to it. On an artifact, the interactive page Claude Code publishes to claude.ai, replying in that thread is unlocked by you: post a comment there with **Send to Claude** selected or with an `@claude` mention. Reading needs no such step, because with comment watching (Claude Code v2.1.228 or later) a session on your computer can receive the comment unprompted. This is the behavior for comments sent to Claude by another editor.